Head office at a ski resort group holds one credential that feeds Claude Platform activity into an operations dashboard. A developer adding tamper checks for one resort's Anthropic access events expects to be blocked until somebody grants additional rights.

No such grant exists. The Access Transparency transparency log (beta), an append-only signed record of those events, has no permission of its own. It uses the Activity Feed's credentials: a Compliance Access Key with the `read:compliance_activities` scope. Any key able to read an organization's Activity Feed can read that organization's whole log, whether the key belongs to the organization or to its parent.

The head-office key therefore works for an enrolled resort, provided each request names that child organization in `organization_id`. Its reach includes entry bundles, which hold the log's leaves, so the event fields stored in them are readable with the same key.